An $11m seed round and contracts with state and federal government took four months to secure, by the CEO's own account, for a team of three founders of whom just one was "properly technical." He said that without Anthropic's tools none of it would have been possible. The claim came from Tanner Jones, speaking in November 2025 about Vulcan Technologies, the regulatory-complexity startup from Y Combinator's S25 batch that builds with Claude Code.